Capturing at 1920x1080 or below spares a computer use agent from one size problem in long sessions. For captures that are too wide or too tall, there are two remedies: shrink each one ahead of its first submission, or, where older screenshots are being pruned, remove them frequently enough to keep the total at 20 or fewer. The constraint behind this is the Claude API's stricter per-image limit on width and height, which takes effect once a request carries more than 20 images.